Microsoft 365 data can be used from Claude for iOS and Claude for Android after Microsoft 365 has been connected to the user's Claude account. For a work or school account, making that connection means waiting until admin setup is complete, clicking "Add" on Microsoft 365 in the list, picking "Work or school account" if the choice appears, and signing in with that account. This sets up the Microsoft 365 connector for the user.